**Q: Getting "C2061: syntax error: identifier 'uint32_t'" from the Zoom Windows SDK. Why?**

The SDK's headers use `uint32_t` but never include `<cstdint>`, the standard header that defines it. That is the root cause given in the Windows build-errors guide of the Zoom plugin for Claude (in anthropics/knowledge-work-plugins). The symptoms it lists are:

```
Error C2061: syntax error: identifier 'uint32_t'
Error C3646: 'GetAudioJoinType': unknown override specifier
Error C2059: syntax error: ')'
Error C2238: unexpected token(s) preceding ';'
```

According to the guide, these errors show up inside two SDK headers: `rawdata/rawdata_renderer_interface.h` at lines 57 and 65, and `meeting_service_components/meeting_participants_ctrl_interface.h` at line 139. Its fix is to include `<cstdint>` yourself before any SDK header.